Started or not started is the difference between two Claude Messages API responses that share one shape. In one, the API deferred a server tool and your results trigger its start. In the other, code is paused midway inside `code_execution`, your results resume it, and the request must include the `id` found in the response's `container` field. The user message of `tool_result` blocks is identical in both. The paused case is programmatic tool calling, where the client `tool_use` block's `caller` field names the calling `code_execution` block.